In a comic-book localization tool, a lead agent delegates lettering checks to a helper agent, and the helper's report looks wrong. The developer's terminal shows the request going out and the report coming back, but she cannot follow the helper's own work.

This is the scope of the terminal view of `ant beta:sessions connect` in the Anthropic CLI. For a multiagent Claude Managed Agents session, in which a coordinator works with subagents, it follows the primary thread only. Messages between the coordinator and its subagents belong to that thread, which is why she sees both ends of the exchange.

Following every thread requires the browser viewer:

```sh
ant beta:sessions connect sesn_011CZkZAtmR3yMPDzynEDxu7 --web
```

This serves the Console's session viewer locally on `127.0.0.1` and prints a URL that works once, within two minutes.